**I manage a sales team and I'd like hard numbers. How much time did Workato's reps save by using Claude with their systems?**

Anthropic's case study on Workato gives two figures for Workato's own sales team, which used Claude connected to business systems through MCP servers. Deal preparation time fell from 3-4 hours to 45 minutes, which the case study reports as a 75% reduction. That time covers comprehensive customer syntheses including analysis, strategy, dashboards and demo videos. Separately, research that had required 30 minutes of manual system checks for each deal inquiry moved to real time through Claude's access to those systems. The case study adds that similar efficiency gains emerged in other Workato functions.